Priyanka coordinates volunteers for a food bank and has only a loose notion of a Claude Code plugin that might help with scheduling. She wonders whether she needs a finished idea before she can begin.

She does not. Phase 1, Discovery, of the plugin-dev command `/plugin-dev:create-plugin` exists to produce a clear statement of the plugin's purpose and target users. If the description passed as an argument already makes the purpose clear, Claude summarizes it and identifies the plugin type, such as integration, workflow, analysis or toolkit.

When the purpose is unclear, as in Priyanka's case, the command has Claude ask four things: what problem the plugin solves, who will use it and when, what it should do, and whether there are similar plugins to reference. On either path, Claude summarizes its understanding and confirms it with her before moving on.